To make the work-product header depend on the user's role, the `## Outputs` section of the plugin config is updated when Part 0 of the IP onboarding interview ends. At the same point, `## Who's using this` and `## Available integrations` are written into the config, directly following `## Company profile`. These recording steps are part of `cold-start-interview`, a skill in the ip-legal (IP Counsel) plugin of Anthropic's claude-for-legal repository.